One brief question, rather than a questionnaire, is how Claude is told to settle the scope of a brand discovery run before it launches. The question covers known locations to prioritize, whether Gong and Granola conversation transcripts belong in the search or only documents do, and which platforms to search, with all connected platforms as the default. This is the scope confirmation step of the discover-brand skill in Tribe AI's Brand Voice plugin.